Months ago, someone on a parking-garage support bot wrote a helper that patches `httpx` to count outgoing calls. The counter rises for the payment service but stays at zero for Claude, even though replies keep arriving.

The Anthropic Python SDK sends its requests with `httpx2`, an API-compatible fork of `httpx`, so tools that patch `httpx` itself don't see them by default. The remedy is `httpx2.alias_httpx()`. After that call, `import httpx` resolves to `httpx2` for the whole process, and patching tools can observe the SDK's traffic.

Timing is the condition. The call is made once, at startup, before anything imports `httpx`, so it belongs at the very top of the bot's entry point:

```python
import httpx2

httpx2.alias_httpx()

# all other imports come after this line
```